# Design note: syncing Claude agent definitions from CI

**Context.** Our agents and environments on Claude Platform change rarely, and we want each change to go through the repository.

**Decision.** We store the definitions as files, under `agents/` and `environments/`, with `claude-lock.json` next to them. A CI job runs `ant apply`, the sync command of the Anthropic CLI (`ant`). Engineers may also run it by hand and inspect results from a terminal.

**Why the CLI.** The working rule is the CLI for the control plane (static resources such as agents) and the SDK for the data plane (sessions and events). Both call the same API, so capability does not settle the choice. What matters is where the call lives, and these calls live in the repository and CI.

**Installation.** The Linux runner uses the install script, which needs no sudo and also works on WSL and macOS. Piped to plain `sh`, it fetches the latest release, and a second run upgrades. We pin a version instead, replacing `X.Y.Z`:

```sh
curl -fsSL https://platform.claude.com/install/ant.sh | sh -s X.Y.Z
```

**Credentials.** CI is non-interactive, so it uses Workload Identity Federation. For manual runs, engineers select a stored login profile with the `--profile <name>` flag on `ant` 2.17.0 or later. The request then disregards `ANTHROPIC_API_KEY`, `ANTHROPIC_AUTH_TOKEN` and `ANTHROPIC_BASE_URL`, and it fails when the profile is missing or not logged in, unless `--api-key-stdin` or `--auth-token-stdin` supplies a credential.

**Known limits.** The `ANTHROPIC_PROFILE` variable lacks this effect, because those three variables still take priority over it. The `ant beta:worker` command pays no attention to `--profile`.